To mark copyright and license, each code file in an anthropics/claude-code-playground entry begins with a pair of comment lines, following the shebang line if the file has one:

```
Copyright <year> Anthropic PBC
SPDX-License-Identifier: Apache-2.0
```

Contributors wrap this text in whatever comment syntax the file type uses. A JSON file, or any other format without comments, does not need the lines. The requirement is listed in the repository's pre-flight checklist, `_template/PREFLIGHT.md`.